Marcus pays for a Max plan and has signed in to Claude Code with his claude.ai account. He still can't set up a job to triage issues each morning from the terminal. Months ago he exported an API key in his shell profile for a side project and forgot about it.

That leftover key is the obstacle. `/schedule`, the CLI command for cloud scheduled tasks (saved Claude Code jobs that run automatically in the cloud, in research preview), requires a claude.ai subscription login, and other credentials take precedence over that login. Marcus should check these places:

1. Remove `ANTHROPIC_API_KEY` or `ANTHROPIC_AUTH_TOKEN` if either is set in his shell.
2. Remove `apiKeyHelper` if it is set in `settings.json`.
3. Switch off any Anthropic profile or federation credential he uses.

With those cleared, his claude.ai login is no longer overridden.